Two engineers on a second-hand clothing app disagree. One ranks listings by the angle between vectors, the other by straight-line distance, and their test outputs keep coming back in the same order.

That result is expected. The app uses embeddings (numerical vectors of meaning) from Voyage AI, a third-party provider, as Anthropic has no embedding model. Voyage AI normalizes its vectors to length 1. On such vectors, cosine similarity and Euclidean distance produce identical rankings, and cosine similarity equals dot-product similarity. Any of the three works. Dot product is a practical pick because it can be computed more quickly than cosine similarity.

```python
import numpy as np
import voyageai

vo = voyageai.Client()
listings = ["Green wool coat", "Linen summer shirt"]
doc_embds = vo.embed(listings, model="voyage-4", input_type="document").embeddings
query_embd = vo.embed(["warm jacket"], model="voyage-4", input_type="query").embeddings[0]

similarities = np.dot(doc_embds, query_embd)
print(listings[np.argmax(similarities)])
```